The rulebook PDF for a board game has been sent to the Claude API without errors, but the developer of the rules-referee app is stuck on the next step. How does a player's question point Claude at that rulebook?

With the Anthropic Rust SDK (in beta), the link is the file's ID. The upload call returns a file value, and its `id` field goes into `DocumentBlockParam::from_file_id()`, which creates a document block, the piece of a message that refers to the uploaded file.

```rust
let upload = Upload::from_path("rulebook.pdf")
    .await?
    .content_type("application/pdf");
let file = client.files().upload(upload).await?;
let document = DocumentBlockParam::from_file_id(&file.id);
```

The app then uses `document` in the message that it sends. A file built in memory with `Upload::from_bytes()` is referenced by its ID in the same way.